**Why the Claude for M365 wizard may ask you to install something**

An admin deploying the Claude Office add-ins on Amazon Bedrock or Vertex AI may see an installation prompt while running `/claude-for-msft-365-install:setup`, the wizard of the `claude-for-msft-365-install` plugin. On those two paths, manifest generation and validation depend on a tool that the wizard looks for, and the prompt appears when the check finds it absent. The required tool is Node.js.